A company selling a Claude-powered real estate listing tool has created a new organization for its staff and is about to point internal scripts at it. The developer assumes that billing and settings follow from the organization serving customers, where the company also uses US-only inference.

Two checks come first. An internal organization, the separate staff organization created in the Verification Portal to get Enterprise Frontier Safeguards (EFS), needs its own credits or a contract before it can send requests. EFS is a beta feature on Claude Platform.

The second check applies to companies that also use US-only inference. They should confirm that each workspace in the internal organization has that setting before sending requests. The developer arranges credits or a contract, reviews every workspace for US-only inference, and then runs the scripts.